Enterprise Frontier Safeguards (EFS), in beta, has a specific rule on Claude Platform on AWS and Claude Models on Google Cloud (Anthropic managed). When a company serves customers from a separate organization, that organization submits the application. Getting EFS into the internal organization means contacting the account team, not opening the Verification Portal (Anthropic's application site) from the internal organization.